**Q: My assumption is that a right click, a screenshot and a scroll in the Claude beta Messages API's computer toolset all have the same outer structure. Correct?**

Yes. `BetaComputerRightClickToolUseBlock`, `BetaComputerScreenshotToolUseBlock`, `BetaComputerScrollToolUseBlock` and the other computer toolset blocks share one shape. `type` is `"tool_use"`, which is also its default. `id` is a string matching `^[a-zA-Z0-9_-]+$`. `toolset_name` is `"computer"`, and `caller` is optional. Two fields depend on the action: `name` equals the action, for example `"right_click"`, `"screenshot"` or `"scroll"`, and `input` has an action-specific type. A scroll block looks like this:

```json
{
  "type": "tool_use",
  "id": "call_1",
  "input": {
    "scroll_amount": 3,
    "scroll_direction": "down"
  },
  "name": "scroll",
  "toolset_name": "computer"
}
```